**Q: My understanding is that a Claude Code mod works out by itself whether a tool call is read-only, and sets a flag. Correct?**

No, the report comes from the tool. The mod's `tool.check` event has a field, `e.isReadOnly`, which is set when the tool reports the call as read-only. The mod's hook, meaning its code for that event, reads the field and acts on it: it can let the calls with `e.isReadOnly` set go through and ask about the others. The claude.com changelog illustrates this with a `tool.check` hook that lets read-only GitHub calls through and asks a person about the rest.